**Hourly sign-in prompts and failed first messages on Bedrock**

A support lead at a retail chain collects complaints about Claude Desktop, which the company runs as a third-party (3P) deployment on Bedrock. Head-office staff cannot finish signing in, store analysts must sign in again every hour, and people who reopen yesterday's session see their first message fail. The team's workaround has been to start fresh sessions.

These symptoms match three Bedrock issues that Claude Desktop v1.11187.4 (2026-06-05) fixed:

- Single sign-on (SSO) failed behind corporate proxies that intercept secure traffic.
- Expired SSO tokens prompted a new sign-in every hour instead of refreshing automatically.
- Resumed sessions failed on their first message.

The support lead checks which version the affected computers run and updates any that are older than v1.11187.4, since all three fixes shipped in that release.